**Q: We have a long list of manual workflows. How should we pick which ones to hand to agents first?**

The 2026 State of AI Agents Report on claude.com gives a two-part test. It recommends prioritizing use cases where agents either amplify expert judgment or eliminate low-value work. Data analysis is its example of the first kind. Process automation is its example of the second, since it reduces friction in repetitive workflows that slow teams down without needing deep expertise. What the report advises against is "simply digitizing existing manual processes." So a workflow should earn its place on your list by meeting one of those two criteria, and being manual today is not enough on its own.